**I assumed that keeping my own API key on my work laptop was harmless, since Claude Code would just ignore it under our gateway policy. Instead, it quits as soon as I launch it. Why?**

A leftover key can stop Claude Code from starting. On a machine where administrator policy requires the Cloud gateway (Claude apps gateway) sign-in, Claude Code can exit at startup when the managed settings set `forceLoginMethod` or `forceLoginOrgUUID` and the machine also has an API credential. Any of these counts:

* An `ANTHROPIC_API_KEY` or `ANTHROPIC_AUTH_TOKEN` variable
* An `apiKeyHelper` setting
* An API key saved by an earlier Claude Console login

The last one can be present even with no variable set in your shell. Remove the credential by following the steps at the end of the startup message.